A TV or kiosk running a Zoom app can get a user's approval without having a browser, because it only has to show an address and a short code, which the user takes to a phone or computer. The address is the `verification_uri` and the code is the `user_code`, both returned by Zoom's `/oauth/devicecode` endpoint. Showing them is step 2 of Zoom's Device Authorization Flow in the Zoom plugin's OAuth flows guide (anthropics/knowledge-work-plugins), which outputs them with these lines:

```javascript
console.log(`\nGo to: ${verification_uri}`);
console.log(`Enter code: ${user_code}\n`);
```